**Q:** When a Zoom RTMS stream ends because a person did something or the app got turned off, which codes tell me that?

**A:** Look at `RTMS_STOP_REASON`, which runs from 0 `UNDEFINED` to 26, with the named reasons prefixed `STOP_BC_`. In the Zoom plugin's RTMS data types reference (anthropics/knowledge-work-plugins), the host, user and app reasons include:

- 1 `STOP_BC_HOST_TRIGGERED`: host stopped
- 2 `STOP_BC_USER_TRIGGERED`: user stopped
- 3 `STOP_BC_USER_LEFT`: user left the meeting
- 4 `STOP_BC_USER_EJECTED`: user ejected by host
- 5 `STOP_BC_HOST_DISABLED_APP`: host disabled the app
- 6 `STOP_BC_MEETING_ENDED`: meeting ended
- 7 `STOP_BC_STREAM_CANCELED`: stream canceled
- 9 `STOP_BC_ALL_APPS_DISABLED`: all apps disabled
- 20 `STOP_BC_RECEIVER_REQUEST_CLOSE`: receiver requested stream close
- 23 `STOP_BC_ADMIN_DISABLED_APP`: admin disabled the app